**Repeating until the output is accepted**

An application built with Claude may need to keep improving a result until it passes review. To do that, rejected output isn't treated as final. The Grader, the role that checks output against criteria, returns feedback to the Producer, the role that created the output, so that the next attempt can be better. Rounds continue up to the point where the Grader gives its acceptance. This reject, improve and resubmit cycle belongs to the evaluator-optimizer workflow pattern.